Isaac handles cloud operations for a market research company. His AWS account team mentioned flex and priority service on Amazon Bedrock, and he wants to pick one for analysts' Claude Desktop requests without building a proxy that adds a header.

Claude Desktop on 3P (third-party inference) has a key for this: `inferenceBedrockServiceTier`, an enum available since version 1.5186.0 and labeled **Bedrock service tier**. It takes `flex` or `priority`, and the app sends the value as the `X-Amzn-Bedrock-Service-Tier` header. Leaving it unset means on-demand. Isaac must check his provider first, because the key is ignored for the Bedrock Mantle provider, Amazon Bedrock's Anthropic-native API surface. If **Inference provider** is set to **Bedrock Mantle**, neither `flex` nor `priority` has any effect.